Tagging in Reader from Claude works on both documents and highlights. A document gains tags through `reader_add_tags_to_document` and loses them through `reader_remove_tags_from_document`. For a highlight, the matching tools are `reader_add_tags_to_highlight` and `reader_remove_tags_from_highlight`. Listing tags is the job of `reader_list_tags`. These five tag tools are exposed by the Readwise plugin in the Claude marketplace.